**Updating managed policy in a running Claude Code session**

An administrator whose policy changes during the day may want open Claude Code sessions to pick up the change without being restarted. Claude Code supports this for policies produced by a policy helper, the deployed executable that emits managed settings: it can re-run the helper periodically in the background. Good output from such a run takes the place of the earlier managed settings, while a failed run leaves the existing policy in effect. Set the managed key `policyHelper.refreshIntervalMs` to turn this on:

```json
{"policyHelper": {"path": "/usr/local/bin/claude-policy", "refreshIntervalMs": 300000}}
```